A recipe-planning app written in C# stores its Claude model name in a configuration file. At startup, the developer wants to look up that one model. Her current code fetches the full list of models and loops through it until the name matches.

The Models API on Claude Platform has a more direct call for this. In the Anthropic C# SDK, `client.Models.Retrieve` takes a model ID as a string and fetches that single model, so the loop can go. With `client` as an `AnthropicClient`, the lookup for `claude-opus-5-6` is one line:

```csharp
var one = await client.Models.Retrieve("claude-opus-5-6");
```

`client.Models.List()` is the call for enumerating models. `Retrieve` fits her case, where the ID is already known.